# Starting a new task that runs only on your computer

A new task that has to run solely on your own machine shouldn't be started in a regular Claude conversation when chat and Cowork are merged into one message box. In that combined experience, Cowork sends conversation tasks to the cloud regardless of device, and only earlier local tasks remain on the computer so they can be finished. For fresh work that runs locally, open the Claude Desktop app and use Claude Code.